**Higgsfield Supercomputer: what does it do, and what's behind it?**

Higgsfield Supercomputer is powered by Claude. It belongs to Higgsfield AI, the AI creative production platform for marketing teams, agencies, and filmmakers that is listed on the Claude Marketplace. The listing gives it two jobs: it helps users work through creative decisions, and it helps them put their ideas into production. So its role covers both the deciding stage of a film or campaign and the step of getting that idea made.